"Not set" and "set to zero" mean different things for an optional request value, and the Anthropic Go SDK keeps them apart. Writing `Y: anthropic.Int(1)` puts 1 on the wire, `anthropic.Int(0)` puts 0 there, and `Name: anthropic.String("...")` sends that string. Skipping the field sends nothing for it. The wrapper type behind this behavior, used for most optional primitive fields in Claude API requests made from Go, is `param.Opt[T]`.